**Q: Our clients care less about the quarter's returns than about whether they're on track to retire or pay for college. Does the client-report skill in anthropics/financial-services address that at all?**

It does, in its planning notes. This is the seventh step of the client-report skill, which Anthropic includes in the meeting-prep-agent plugin. The planning notes cover progress toward financial goals, with retirement and education given as examples. They also record any plan changes or recommendations, upcoming action items and the next review date. Within the report, planning notes get one page, which comes after the activity summary and just before the closing page of disclosures and disclaimers.